Daniela maintains a Python application in which Claude calls a rendering tool that is slow to finish. She has patched around the delay with a second, home-made tool that checks on the job, and she wants to know whether the Claude API has built-in support for asynchronous tool work before she extends that patch.

The feature to evaluate is async tools, which the Anthropic Python SDK added in version 2.19.0 (2026-12-09). That release brought three pieces:

- `status`, a field on tool results
- `wait_20261101`, a tool
- `capabilities.async_tools`, an entry under `capabilities`

Her project pins version 2.18.0, which predates all three, so her first step is to raise the pin to 2.19.0 or later. After that she can work with these three names in the SDK.